The Canva plugin for Claude is operated in plain language: once it is installed, users describe what they want. Its marketplace listing offers example prompts, including "Check this Canva design against my brand kit", "Bulk create designs from this spreadsheet using my brand template", "Edit the headline text in my Canva design" and "Give me feedback on this design's visual hierarchy". The bulk-create skill behind the second prompt requires a Canva Enterprise plan.